**pypdf and qpdf in the `pdf` skill's quick reference**

pypdf appears as the best tool for two tasks in the quick reference table of the `pdf` skill, part of the research-agent demo in anthropics/claude-agent-sdk-demos. For merging PDFs the table gives `writer.add_page(page)`, and for splitting PDFs it describes the approach as one page per file. qpdf holds a separate row as the best tool for merging on the command line, listed with `qpdf --empty --pages ...`.

```bash
qpdf --empty --pages file1.pdf file2.pdf -- merged.pdf
```